**Q: Is there something on Claude Platform for tying a request to a particular user record, and can I edit or remove those records later?**

That feature is User Profiles. You can create a profile, attribute requests to it, and later update or delete it; create and attribution code is documented for each SDK. The rules for User Profiles are documented separately for each cloud platform, so read the ones for the platform you run on. There is also an eligibility check that covers which customers are eligible for zero data retention. Start at `https://platform.claude.com/docs/en/manage-claude/user-profiles.md`, which links to pages on each of these topics and to one explaining who needs User Profiles.